# Briefing: the `web_search` block returned by `anthropic_beta_agents`

**Context.** `anthropic_beta_agents` is a data source in the Anthropic Terraform provider. The provider is in public beta, and breaking changes may require configuration updates. The data source reports agents in its `items` list, and the settings of the web search tool appear at `items.tools.agent_toolset_20260401.configs.web_search`. Everything in that block is read-only.

**Top level.** The block has five attributes. `allowed_domains` and `blocked_domains` are both lists of strings, and `enabled` is a Boolean. The remaining two are nested: `permission_policy` is the permission policy for tool execution, and `user_location` is the approximate user location for search result localization.

```text
web_search
  allowed_domains     List of String
  blocked_domains     List of String
  enabled             Boolean
  permission_policy
    always_allow
    always_ask
    auto
  user_location
    city              String
    country           String
    region            String
    timezone          String
```

**Permission policy.** Three nested variants make up `permission_policy`: `always_allow`, `always_ask` and `auto`. None of them contains any attribute, so there is nothing further to read below those names.

**Location.** Four String attributes make up `user_location`. The `city` attribute holds a city name, and `region` holds a region or state name. A format is specified for the other two. The `country` value is a two-letter ISO 3166-1 country code in uppercase, and the `timezone` value is an IANA timezone identifier such as "America/Los_Angeles". Together the four describe an approximate location, and their purpose is to localize search results.